AWS Organizations offers the broad place to attach a Deny policy against long-term Amazon Bedrock bearer tokens (API keys that can call Claude). Applied to a member account as a service control policy (SCP), it blocks the tokens of all IAM users in that account, new ones included. Applied to one IAM user, it blocks that user's tokens. The per-user route has a gap: the Amazon Bedrock console creates a new IAM user for each long-term token, so tokens generated there later are missed. The policy blocks use, not generation.